Among Anthropic's customer stories is one filed under the Claude Platform product, with AWS listed as partner, that profiles a large software company located in North America. The subject of that case study is Amazon Q in Connect, the Claude-powered customer service assistant that Amazon Connect provides for support agents and for end-customers.